A product engineer at a furniture retailer has started sending customer photos to Claude, and the results are uneven: a miscount here, a misread dial there. She wants a short, practical list of things to try.

The Claude Cookbook has a notebook for this, "Best practices for using vision with Claude", written by Alex Albert and published on May 8, 2024. Its Python examples use the Anthropic SDK and cover techniques such as these:

- **Role assignment with step-by-step thinking:** tell Claude what kind of expert it is and ask it to reason before answering.
- **Visual prompting:** write the question, or highlight a region, inside the image itself.
- **Few-shot examples:** show sample images with correct answers first. This doesn't always work with images, but it is worth trying.

Each technique comes with code and a sample response, so she can test them on her own photos.